Late on a Friday, Hannah, the only backend developer at a tutoring startup, notices that an abandoned monitoring service is still receiving Claude API trace data. She doesn't want to write a program for a one-time job. She has a terminal, her API key, and the destination's `tdst_...` ID.

A single curl command to the Claude API's beta Delete a Telemetry Destination endpoint is enough. With `DESTINATION_ID` and `ANTHROPIC_API_KEY` set in her shell, she runs:

```bash
curl https://api.anthropic.com/v1/organizations/telemetry_destinations/$DESTINATION_ID \
    -X DELETE \
    -H 'anthropic-version: 2026-10-21' \
    -H "Authorization: Bearer $ANTHROPIC_API_KEY"
```

The `-X DELETE` flag sets the method, and the key goes in the `Authorization` header as a bearer token. The API then stops sending spans to that destination. Hannah should double-check the ID first, since a deleted destination can't be restored.